**Q: Checking before I wire this up: in Zoom cobrowsing, the customer kicks things off and the agent comes in with a code, right?**

Yes, and the code is a PIN. In the typical Zoom Cobrowse SDK flow described by the Zoom plugin's cobrowse-sdk skill (part of Anthropic's knowledge-work-plugins repository on GitHub), the customer is the one who starts the session, and the customer receives a PIN on doing so. The agent then joins that session using the same PIN. These are steps three and four of the skill's five-step lifecycle, and they come after the SDK has been initialized on the customer and agent pages and role-specific JWT tokens have been generated.